**`"filesystem"`, `"command": "npx"` and `"-y"` in Claude Desktop's MCP configuration**

Three parts of the Model Context Protocol (MCP) Filesystem Server entry in Claude Desktop's `claude_desktop_config.json` each have a distinct job:

```json
"filesystem": {
  "command": "npx",
  "args": ["-y", "@modelcontextprotocol/server-filesystem@2.4.1", "/Users/username/Desktop"]
}
```

- `"filesystem"` is a friendly name for the server, and it appears in Claude Desktop.
- `"command": "npx"` runs the server with the npx tool from Node.js.
- `"-y"` automatically confirms the installation of the server package.